**I point Claude Code at a model it doesn't recognize. Are long answers capped at 32,000 tokens for good?**

No, that number is not the end of the reply. Claude Code 2.1.327 (November 17, 2026) improved long replies on unrecognized models: when a reply was cut at 32,000 output tokens, it continued with a higher limit of 128,000. So 32,000 is the point where the cut occurs, and 128,000 is the limit that applies to the continuation. This improvement was specific to models that Claude Code does not recognize. If your long replies aren't continuing after the cut, run `claude --version` and check that you are on 2.1.327 or later.